**Q: I'm pretty new to Zoom apps and I'd like to build a little dashboard showing our team chat history. What permission am I supposed to ask for?**

Zoom apps request permissions as OAuth scopes, and the classic scope for chat reporting is `report_chat:read:admin`. Its description is "View your team chat history report". The scope is narrow, with exactly two associated APIs: Get chat message reports and Get chat sessions reports. Neither of those appears under the general `report:read:admin` scope, which lists meeting, webinar, usage and billing reports instead. Both scopes sit in the Report category of the classic scopes reference that ships with the `oauth` skill of the Zoom plugin for Claude, in the anthropics/knowledge-work-plugins repository.